On Monday morning, a virtual assistant for a small coaching business has a mixed to-do list: find one client's record, see what sold over the weekend, check how a launch funnel is doing, fix a lesson, go through new sign-up forms and start on a newsletter. All of it lives in ClickFunnels.

With the ClickFunnels connector for Claude, each item can be a request in a chat. Users can ask Claude to look up contacts, review store orders, check funnel performance, update course content, manage form submissions and draft email campaigns. The assistant might type "Review the store orders from this weekend" and then "Draft an email campaign for the new course," and Claude works with the connected ClickFunnels account for both.